No other workloads may run on the Kubernetes nodes that host self-hosted Claude Managed Agents sandboxes under the standard `runc` container runtime, where agents' commands share the node's kernel. Reserving a node takes two markings. To keep other pods away, apply the taint `cma.anthropic.com/sandbox-node=true:NoSchedule`. Each of those nodes also needs the label `cma.anthropic.com/sandbox-node=true`, which the `runc` RuntimeClass uses in its node selector.